Every 2 hours, every 4 hours and daily are the internal follow-up intervals for escalated issues rated Critical, High and Medium respectively. Customers hear back on a separate schedule: every 2-4 hours (or as the service level agreement requires) when the issue is Critical, every 4-8 hours when it is High, and every 1-2 business days when it is Medium. This severity-based cadence is defined in the customer-escalation skill, which Anthropic includes in the customer-support plugin of its anthropics/knowledge-work-plugins repository.